**Step 10 of the Claude for Manufacturing `onboarding` skill: commercial rates**

Step 10 of `onboarding`, the first-run setup skill in the Claude for Manufacturing plugin, captures the plant's commercial rates: labor rate, burden rate, margin rules and downtime cost per hour. It records the actual values, not a pointer to the person who holds them, so that the `quote-build` and `daily-production-report` skills can price without asking again. The full rule for handling these rates is in the plugin's `shared/secret-config.md` file, and Step 10 applies it.